# Reference: memory or disk for credentials in Claude Desktop on 3P

Claude Desktop on third-party (3P) handles a credential according to how it is delivered. Several cases rely on secure storage, the operating system's own facility: Keychain on macOS, DPAPI on Windows, and GNOME Keyring or KWallet on Linux.

| Delivery | Handling |
| - | - |
| Managed configuration, such as `inferenceGatewayApiKey` or `inferenceBedrockBearerToken` | Read from the OS preference store or registry at launch, then held in memory |
| Credential-helper output | Held in memory for `inferenceCredentialHelperTtlSec` seconds, then discarded and re-fetched |
| API key saved in the in-app configuration window | Stored in the `configLibrary/` files, encrypted with secure storage where the app can use it |
| OAuth tokens from in-app Google sign-in, or from MCP servers with `oauth: true` | Stored in the application-data directory, encrypted with secure storage |

## Saved API keys

The encrypted handling requires version 4.4212.0 or later. A key that an earlier version saved does not have to be re-entered to gain encryption, because the app encrypts it at the next launch where secure storage is available.

## OAuth tokens

The MCP servers in the last row are those defined in `managedMcpServers` or in an `org-plugins/` plugin. When secure storage is out of reach, the app keeps these tokens only in memory until the user quits:

- On Linux without an unlocked keyring, in version 20.10192.0 or later.
- On a Mac whose keychain can't be opened, in version 20.12914.0 or later.
- On Windows while secure storage isn't available, also in version 20.12914.0 or later.

Sign-ins to plugin servers are a separate category with their own storage, and the OAuth row does not describe them.